**Q: Could someone translate this snippet for the `anthropic` Python SDK 1.x? It comes from an old tutorial that I'm learning from.**

```python
completion = client.completions.create(
    model="claude-2.1",
    max_tokens_to_sample=256,
    prompt=f"{HUMAN_PROMPT} Why is the sky blue?{AI_PROMPT}",
)
```

That tutorial uses Text Completions, which 1.x removed. The Messages API version looks like this:

```python
message = client.messages.create(
    model="claude-opus-5-6",
    max_tokens=256,
    messages=[{"role": "user", "content": "Why is the sky blue?"}],
)
print("".join(block.text for block in message.content if block.type == "text"))
```

The question moves out of the marker-wrapped string and into a `user` message, and the 256-token limit is passed as `max_tokens`. The last line prints the reply by joining the text blocks of `message.content`. The model changes too: `claude-2.1` belongs to the retired `claude-2.x` line, which returns a 404 whichever SDK version you run, so the new call names `claude-opus-5-6`.